**Lots of my `anthropic_access` events have no `resource_details`. Do I build an object with null id, parent and type for the leaf?**

Use a plain `null` for the whole value. Many access events carry no `resource_details`, and in the Access Transparency transparency log (beta, Claude Compliance API) an omitted or `null` object enters the leaf as `"resource_details":null`. The same goes for `actor`.

When the event does carry the object, the leaf holds exactly its documented keys: `type` and `email_address` for `actor`, and `type`, `id`, and `parent` for `resource_details`. Both `actor.email_address` and `resource_details.parent` are always `null`. A served `{ "type": "message", "id": "msg_01HXAMPLE12345678" }` thus becomes:

```json
{"id":"msg_01HXAMPLE12345678","parent":null,"type":"message"}
```